Picking out the calls meant for one browser driver is your job when you run the agent loop yourself with the beta browser toolset in the Anthropic SDKs. Each `tool_use` block in `response.content` has a `toolset_name` field, and a block belongs to the driver `browser` when that field matches the driver's own name:

```typescript
const calls = response.content.filter(
  (block): block is Anthropic.Beta.BetaToolUseBlock =>
    block.type === "tool_use" && block.toolset_name === browser.toolsetName
);
```

TypeScript reads that name from `browser.toolsetName`, and Python reads it from `browser.toolset_name`.